Picking a Claude model at runtime according to what it can do requires capability data that a program can read. The same data answers everyday developer questions, such as which models offer a certain feature, whether a particular model accepts images or supports effort, or what context window it has. For both runtime selection and these lookups, the tool to reach for is the Claude Models API.